n8n's AI Workflow Builder, powered by Claude, typically produces the first generation of a workflow in three minutes, according to the Claude customer case study on n8n. Building a workflow manually usually takes 10-30 minutes. The three-minute figure refers to the first generation; the case study says the builder delivers roughly 80% of a target workflow, with engineers handling the final refinements.